Between visits, an aquarium-maintenance assistant needs to recall each tank's fish and water-change schedule. Its developer labels every outgoing call in his logs and wants to know exactly which calls the published data handling status describes.

The feature in use is the memory tool on Claude Platform, which lets Claude request file operations under `/memories` that the application then runs on its own storage. The tool's data handling status names one applicable endpoint: `/v1/messages` with the `memory` tool included in the request. Those requests are HIPAA eligible. They are also eligible for zero data retention (ZDR), although restrictions apply to Covered Models.

In the logs, the label therefore belongs on Messages API requests that carry `memory`. The entry should record the model as well, because the ZDR restriction depends on whether that model is a Covered Model.